**How tool runner loops end: C#, Java and Go compared**

An agent loop needs a reliable exit. The beta tool runner in Anthropic's SDKs normally stops when a response has no tool calls and your code has left the message history alone, but the details that protect this exit differ by language.

**C#: the stop reason decides.** Only three stop reasons keep the C# runner going: `tool_use`, `pause_turn` and `compaction`. After any other, it exits, and a state change made by your code does not keep it alive. The practical rule is to modify state only when the stop reason is `tool_use`. A guard at the top of the loop body enforces this:

```csharp
await foreach (var message in runner)
{
    var toolUseBlock = message
        .Content.Select(block => block.TryPickToolUse(out var toolUse) ? toolUse : null)
        .FirstOrDefault(toolUse => toolUse is not null);

    if (message.StopReason != "tool_use" || toolUseBlock is null)
    {
        continue;
    }

    // State changes belong below this point.
}
```

The `continue` leaves state untouched on turns with no tool call to run, so the loop exits normally.

**Java: your branching decides.** A call to `setNextParams()` inside the loop discards the yielded message and sends your parameters next. Restrict it to one branch, such as the `max_tokens` stop reason. Normal turns then fall through to the runner, which appends them and exits when no tool calls remain.

**Go: a `nil` message signals the end.** A loop around `runner.NextMessage(ctx)` checks `err` and breaks when the message is `nil`. An assignment such as `runner.Params.MaxTokens = 2048` between calls applies to the next request.

As an outer bound, pass `maxIterations` in C#, `.maxIterations()` in Java or `MaxIterations` in Go.